The booking system at a veterinary clinic is written in Go, and its maintainer wants to add Claude-drafted appointment reminders. She has read the method signatures for the Anthropic Go SDK, but she learns faster from a complete program that she can run and then modify.

Such programs already exist. Each Anthropic SDK repository on GitHub ships runnable example programs in a directory named `examples/`. For Go, the repository is `https://github.com/anthropics/anthropic-sdk-go`, so she opens `examples/` there and starts from a program written for her language.

The same arrangement holds for the Python, TypeScript, Java, Ruby, C#, PHP and Rust SDK repositories. One difference matters if she later works in another language: the Rust repository has `examples/` too, but without the refusal-fallback (`fallbacks`) examples that the others include.